Every time Kenji's agency takes on a new client repository, he spends the first hour writing a checklist of the Claude Code files he wants for it, then prompts for each one separately. He would prefer to be asked up front.

Claude Code's `/init` command can do the asking. With the environment variable `CLAUDE_CODE_NEW_INIT` set to `1`, `/init` runs an interactive setup flow. It first asks which files to generate, with CLAUDE.md, skills and hooks among the choices, and only then explores the codebase and writes them.

```bash
export CLAUDE_CODE_NEW_INIT=1
claude
```

Kenji then types `/init` in the session. A variable exported this way lasts for that terminal session, so he adds the `export` line to `~/.zshrc` to have the flow available each time.